**Made a skill, asked Claude for the task, got generic output. Was the skill even used?**

Claude's thinking will tell you. When Claude loads a skill, the thinking shows "Reading [your skill's name]". For a skill that covers quarterly business reviews, for example, you would see "Reading QBR skill".

If the line is missing, the task you described didn't match your skill's name or description, which is what Claude uses to recognize a skill. You can reword the request, adjust the skill's name or description, or mention the skill by name. Then try again and look for the line.